# Local time or UTC: scheduling an agent for offices that change their clocks

Suppose a Los Angeles office wants an agent briefing at 7:00 every weekday morning, and the same company wants a data rollup once per night. Both jobs can be scheduled deployments in Claude Managed Agents (beta, header `managed-agents-2026-04-01`), which start agent sessions from a cron `expression` and a `timezone`.

The expression is standard POSIX cron with five fields: `minute hour day-of-month month day-of-week`. Minutes come first, so `"0 20 * * *"` reads as 8:00 PM every day. The Claude Console can generate an expression and validate one written by hand. The timezone is an IANA identifier.

For the briefing, local time is the natural choice:

```json
{"type": "cron", "expression": "0 7 * * 1-5", "timezone": "America/Los_Angeles"}
```

Schedules match the wall clock literally, so this one follows the office through daylight saving changes with no edits. The same rule keeps `"0 20 * * *"` in `America/New_York` at 8:00 PM whether EST or EDT is in effect.

The rollup needs more care, because literal matching has two side effects in the early morning. On a spring-forward day, a time such as 2 AM does not exist locally, and a schedule set for it is not triggered. On a fall-back day, some times occur twice, and a schedule set for one of them fires twice. A 2 AM rollup would therefore lose a night, and one placed in the repeated hour would run double.

When a missed or duplicate execution is unacceptable, there are two remedies. One is to keep the local timezone and move the job outside the 1–3 AM window, to 4 AM for example. The other is to express the schedule in UTC.